"Keep `PROGRESS.md` current" is one of the conventions in the example CLAUDE.md of Anthropic's repository anthropics/cwc-long-running-agents. `PROGRESS.md` is the handoff note that a long-running Claude Code agent leaves for its next session. After each completed item, Claude is to update it in three ways: check off what is done, add what it learned, and note what is next. The stated reason is that "Future sessions read this file cold."